Say your organization caps checked files at 10 MB and a member uploads a 12 MB file that a file check covers. By default, Inference hooks (Claude Enterprise, file checks in beta) refuse it, unless shadow mode is on, the file falls outside the rollout percentage, or it's a case that file checks don't cover. The setting responsible is **Files over the limit**, set to **Block (default)**. Under **Allow with no check**, the file proceeds and your AI security server gets no file frame for it, so exceeding **Largest file size (MB)** becomes a way around inspection.